A café owner has Claude Code producing a promotional image of someone holding a mug while she serves customers. The first result shows a wrist that does not connect to the arm. She would rather not be pulled away from the counter over every flawed attempt.

The QuickDesign skill, part of the `quickdesign` plugin in anthropics/claude-plugins-community, covers this situation. It warns that Nano Banana 2 hallucinates hands and wrists when a subject holds a partly hidden prop, and it tells Claude to try 1–2 silent regenerations before paging the user. A silent regeneration is a fresh attempt made without interrupting the person. The skill explains the reasoning this way: "Silent regen ~12cr is cheap; the user's attention is not." At about 12 credits per attempt, Claude retries once or twice and only then brings the problem to her.